Both zero data retention (ZDR, here meaning Anthropic's Legacy ZDR arrangement) and HIPAA readiness can be obtained for Claude on Google Cloud when Anthropic is the data processor. An organization has to request ZDR, and it must meet the platform's specific requirements to get HIPAA readiness. The offering where these two Anthropic arrangements apply is named Claude Models on Google Cloud (Anthropic managed).